A 30% speedup in document verification was reported by a team whose agents learned to spot recurring document issues and remember them across sessions. In the team's words, the common issues its agents identified included "ones we didn't think about." The company is Wisedocs, whose verification pipeline was built on Claude Managed Agents and used its cross-session memory.